**Scope of the Commercial Terms for Enterprise Admin Console users**

Anthropic's Commercial Terms of Service reach different things depending on the inference provider, for an organization that manages Claude Desktop on third-party (3P) mode from the Anthropic-hosted Enterprise Admin Console for Desktop 3P. With Google Cloud's Agent Platform, Amazon Bedrock, Microsoft Foundry or a compatible gateway, the Commercial Terms apply only to use of the console, unless the organization and Anthropic have mutually agreed otherwise. With Claude Platform on AWS or Claude Models on Google Cloud (Anthropic managed), the Commercial Terms also govern the users' conversations.